**`bootstrapUrl` missing from a Claude Desktop managed profile**

`bootstrapUrl` is the profile key that tells Claude Desktop where to reach Claude for Government. If a managed profile sets a key such as `desktopHome` or an `otlp*` telemetry key and omits `bootstrapUrl`, the app shows only the claude.ai sign-in screen. This happens even on a device that an administrator had already connected to Claude for Government through the app's built-in configuration window. To fix it, either add `bootstrapUrl` to the profile or remove the profile, then fully quit and reopen the app.